Before a game studio's operations engineer, Kwame, can let Claude look at server metrics in the team's channels, he has to decide whose Datadog keys to use. His first idea is to reuse his own, since they already work.

The Datadog connector in Claude Tag is meant to run on Claude's own credential, not a person's. Kwame does the setup in Datadog:

1. Create an API key under a service account.
2. Create an Application key under the same service account.
3. Restrict the Application key to read-only roles, because it's the key that carries the read scopes.

He then enters the two keys in Claude Tag's connect form as **Claude's API key** and **Claude's application key**. Datadog's guide to creating them is at https://docs.datadoghq.com/account_management/api-app-keys/.